The brand-review skill in Anthropic's marketing plugin (knowledge-work-plugins repository) lists four decisions under the heading "Competitor and Category Terms". The first is how to refer to the product category, using the brand's preferred framing. The second is how to refer to competitors, either by name or generically. The third is which competitor-coined terms to avoid, and the fourth is the brand's preferred differentiation language.